**Calling Update Workspace Member with curl**

Update Workspace Member, the Claude API endpoint that changes a user's workspace role, can be called with curl. The command below sets the role to `workspace_admin` for the user `$USER_ID` in the workspace `$WORKSPACE_ID`. It passes the API key from `$ANTHROPIC_API_KEY` as a bearer token in the `Authorization` header.

```bash
curl https://api.anthropic.com/v1/organizations/workspaces/$WORKSPACE_ID/members/$USER_ID \
    -H 'Content-Type: application/json' \
    -H 'anthropic-version: 2026-10-21' \
    -H "Authorization: Bearer $ANTHROPIC_API_KEY" \
    -d '{"workspace_role": "workspace_admin"}'
```